Where a long draft should appear in a tool call, a marketing agency's transcript viewer shows a short string beginning with `sha256:`. The developer suspects corrupted data. The viewer renders remote session transcripts from the Compliance API (`/v1/compliance/apps/sessions/remote/{session_id}/messages`), available to Claude Enterprise organizations.

The string is a file reference. In some organizations, Claude can send text to a connector through a file. The `input` of the `tool_use` block then holds `sha256:<hash>:<path>` in place of a long text argument. The `tool_result` block normally ends with one `text` entry for each such reference, consisting of the line `[Text from file sha256:<hash>:<path>]` followed by the text. To display the draft, the viewer can take the reference from `input`, find the entry whose first line contains it, and show what follows. An entry can be missing, so the lookup needs a fallback.